The code-review skill in Anthropic's Engineering plugin (anthropics/knowledge-work-plugins) does more when a source control tool is connected, a connector it refers to by the placeholder `~~source control`. In that case the skill tells Claude to pull the pull request (PR) diff automatically from the URL and to check CI (continuous integration) status and test results. Both steps depend on that connector being present.